**Minutes of a fictional Agent Skills review board (Claude Platform deployment)**

The board governs Agent Skills, the `SKILL.md` directories that the company's Claude agents load, and decides on the basis of evaluation results.

**Item 1: merging three sales Skills.** The sales team asked to replace `formatting-sales-reports`, `querying-pipeline-data`, and `updating-crm-records` with a single `sales-operations` Skill. No evaluation results for the combined Skill were attached. *Deferred.* A merge goes ahead only when evaluations confirm that the consolidated Skill performs equivalently to the individual Skills it replaces.

**Item 2: a new proposal-writing Skill.** With this Skill added, two existing Skills stopped receiving queries that they used to handle, because its description covers too much ground. This fails the coexistence check, which asks whether an addition degrades other Skills. *Returned.* The author may narrow the description or consolidate the overlapping Skills.

**Item 3: the finance report Skill.** Its reports repeatedly show formatting errors and omit data, which fails the output quality check for correct, useful results. *Update ordered.* The owner will rewrite the instructions or add validation steps. The new version is promoted only after the full evaluation suite passes, and if failures persist across updates the board will deprecate the Skill.

**Item 4: a Skill for a discontinued workflow.** The workflow has been retired. *Deprecated.*

**Item 5: an incident response Skill.** Review and testing are complete. *Approved.* It will be uploaded through the Skills API, which gives it workspace-wide access, and entered in the internal registry with its purpose, owner, and version.

**Standing reminder.** Owners should update a Skill when its workflow changes or its evaluation scores decline.